**"Unlikely to be related" versus "Not Related" on the five-category scale in the clinical-trial-protocol skill's template: what's the difference?**

In the example text of the NIH/FDA template in Anthropic's clinical-trial-protocol skill, "Unlikely to be related" means the adverse event's timing relative to administration of the study intervention makes causation improbable, and other drugs, chemicals or underlying disease provide plausible explanations. "Not Related" is a firmer finding: the event is completely independent of administration, and/or evidence shows it is definitely related to another etiology (cause). That lowest category carries a documentation requirement, as the clinician must record an alternative, definitive etiology.